Someone still deciding whether Claude suits their product and someone who has already started building on Claude both fall within the intended audience of the same on-demand session. Anthropic names these two groups in its description of "Building Agents with Claude Opus 4.8: Live Demos with Letta and Browserbase," a webinar in which Letta and Browserbase share how they use the model.